**Q: We enable our Anthropic federation rule through `workspace_ids`. My understanding is that the service account it points at also has to belong to the workspace. Is that correct?**

Yes. A federation rule binds an external OIDC identity to Anthropic and mints a token scoped to one workspace. When the rule is enabled via `workspace_ids` or `applies_to_all_workspaces`, the target service account must be a member of the workspace the token is scoped to. The default workspace is covered automatically, because the service account is implicitly a member of it.

One kind of rule is exempt: those carrying only the legacy `workspace_id` binding (singular) do not enforce the membership requirement. Anthropic documents this behavior for the `anthropic_federation_rule` data source in its Terraform provider.